**Residual risk after code-level enforcement**

Residual risk is the influence that injected tool output keeps once a Claude Platform application enforces approvals in its own code. The checks themselves hold: tool output cannot get past them. It can, however, change which approved step or listed value Claude uses, and when. For agents with async tools (results delivered later than their calls), treating output as untrusted, labeling third-party text and escaping angle brackets lower this risk without removing it.